A cloud session in Claude Code runs in a cloud VM that starts from a fresh clone of your repository, and it keeps working after you close your laptop. Pick it for a long task when two things are true: your GitHub repository holds everything the task needs, and your computer can't stay on. Whatever lives only on your machine stays behind. Run `git status`, push what the task requires, and then start the session with `claude --cloud` followed by a description of the task. Cloud sessions are available on Pro, Max, Ultra, and Team plans, and to Enterprise users with premium seats or Chat + Claude Code seats.